An agent that is compromised or prompt-injected might introduce a malicious change; an agent might take in poisoned supply-chain components or dependencies as trusted input; and well-known kinds of application vulnerability now show up in greater volume. These three threats define what Anthropic's security team was designing against in its software development lifecycle. Each control that Deputy CISO Jason Clinton describes in his July 21, 2026 article, "How Anthropic secures its AI-native software development lifecycle," corresponds to one or more of them.